A pub-quiz generator built on Claude has improved a lot since its first prompt. A judge model compares each new batch of questions with saved output from that first prompt, and version six won almost every matchup. So did seven and eight. The developer is tempted to overwrite the saved files with version six's questions.

The win rate has saturated: once a variant sits near 100% against the frozen reference (the baseline outputs saved once to disk), the metric stops discriminating between variants. The fix is to add a reference, not swap one. Freeze version six's outputs as a second reference, judge later variants against both sets, and carry both win-rate columns forward in the report. The original reference is not replaced; it stays on disk with its own column.